**The thread helper's send method, called with no messages**

Calling the send method of the SDK message thread helper with no messages re-sends a turn that was interrupted. This call exists for dropped streams, which the helper never retries by itself. The helper manages a message thread, the beta Claude Messages API feature that stores a conversation on the server for a short time. The method is `send` in Python, TypeScript, Java and PHP, `Send` in C# and Go, and `send_message` in Ruby.